Two teams at a game studio disagree about where tasks live. One uses ClickUp and the other uses Basecamp, and their producer wants to know whether both can work with the same roadmap assistant.

Anthropic's product-management plugin, from the knowledge-work-plugins repository, groups these tools under the placeholder `~~project tracker`, which means whichever tracker the user connects. It includes MCP servers, the connectors to outside tools, for five products: Linear, Asana, monday.com, ClickUp and Atlassian (Jira/Confluence). Shortcut and Basecamp appear as other options.

The ClickUp team is therefore covered by an included server. The Basecamp team's tool is a listed alternative rather than an included one. The plugin's `.mcp.json` pre-configures specific servers, but its workflows are written by category, and any MCP server in the project tracker category works.